A developer who constrains Claude's reply to a JSON schema through the Claude API may have four kinds of question. Does the API accept a given JSON Schema feature? How is the order of properties treated? What limits apply to a schema's complexity? How is the schema compiled? On Claude Platform, those four topics (feature support, the ordering of properties, limits on complexity, and compilation of the schema) together make up the structured outputs schema rules. Structured outputs is the feature that holds Claude's response to the schema supplied with a request.